**Q: Debugging with Claude Code. How should I word it for failing tests versus a stack trace?**

Anthropic's Claude Code communications kit, a set of rollout materials for admins, offers a prompt template for each case. When tests are failing and you want the bug fixed, use this and replace `[file]` with the real test file:

```
the tests in [file] are failing — figure out why and fix it
```

When you have a stack trace, supply it along with this request:

```
here's the stack trace — find the root cause, don't just paper over it
```

The first asks Claude Code for both the diagnosis and the fix. The second tells it explicitly that you want the underlying cause, not a patch that hides the symptom.